Checking everything that caps an organization's Claude API usage takes two stops. For the monthly cost ceiling, open `https://platform.claude.com/spending/spend-limits`. For the ceilings on requests and tokens per minute, open `https://platform.claude.com/spending/rate-limits`. These are the Spend limits page and the Rate limits page, and both are part of the Claude Console. Someone who reviews only one of them has seen only one of the two limit types on the usage tier.